`SKILL.md` reaches Claude's context window through a bash read from the filesystem. This file holds the main instructions of an Agent Skill, a directory of packaged expertise on Claude Platform. The read takes place when the user requests something that matches the Skill's `description`, the frontmatter field saying what the Skill does and when to use it. Before such a request arrives, the body of the file is absent from context. For a custom Skill named `pdf-processing`, the call looks like this:

```
bash: cat pdf-processing/SKILL.md
```